"Clone the contents of QBO A into QBO B" was, by one listing author's account, the craziest use case they tried with their Claude marketplace plugin, and they reported the outcome as "it worked". QBO stands for QuickBooks Online, the service that the plugin lets Claude read from and write to. The anecdote comes from the listing for Meridian Connector for QuickBooks.